Two items sit on a platform architect's desk. An interface his company calls everywhere is being retired, which affects a huge number of files. Separately, he has a design decision where a mistake would be expensive to undo.

Anthropic lists both kinds of work among the uses of dynamic workflows in Claude Code, where Claude runs many subagents in parallel. The first is large migrations and modernization efforts: Anthropic says Claude can handle framework swaps, API deprecations, and language ports that span thousands of files, end-to-end. The second is "Critical work you need checked twice". When the cost of a wrong answer is high, a workflow gives Claude independent attempts at the problem, along with adversarial agents that work to break the result before the user sees it. His retiring interface fits the first use and his design decision fits the second.